**A coworker on a Mac sent me her list of Claude Desktop Code tab shortcuts, but I'm on Windows. Do I just swap Cmd for Ctrl everywhere?**

Not quite, because two combinations translate differently. For the Code tab on Windows and Linux, convert the macOS keys like this:

- **Cmd+Option** becomes **Alt**
- **Cmd+Ctrl** becomes **Ctrl+Alt**
- **Cmd** becomes **Ctrl**

Any shortcut that begins with Ctrl is identical on all platforms, so Ctrl+O and Ctrl+Tab need no change. Applying the rules, Cmd+N (new session) is Ctrl+N for you, Cmd+Option+0 is Alt+0 rather than Ctrl+Alt+0, and Cmd+Ctrl+W, which takes the focused session out of split view, is Ctrl+Alt+W.